Extra model requests on an inference provider's bill can come from agents reading web pages on self-hosted Claude Managed Agents. A model request is added each time a page is fetched, and the provider bills you for it. The tool responsible is `web_fetch`, one of the two web tools that a self-hosted server keeps off by default.